**Q: React Native, Zoom Video SDK. Which calls, in what order?**

The video-sdk skill in the Zoom plugin, a partner-built Claude plugin in Anthropic's knowledge-work-plugins repository, gives this sequence:

```text
React Native app
  -> initSdk
  -> addListener(EventType...)
  -> joinSession(joinConfig)
  -> helper operations
  -> leaveSession
  -> cleanup
```

`initSdk` comes first, followed by `addListener(EventType...)` to register SDK event listeners. The app then enters the session with `joinSession(joinConfig)`. Helper operations, the stage where the app drives media and features through helpers, sit in the middle. `leaveSession` follows them, and cleanup of SDK resources is the final stage.